A warning that the secret `HF_TOKEN` does not exist may show up when downloading the AI ArXiv chunks from Hugging Face, as it did in the Colab run of the March 14, 2024 Claude Cookbook tutorial "Claude RAG agents with LangChain v1". It does not stop the download: public datasets work without a token, though using one is recommended. The resulting dataset has 20,000 rows, the first ones in the training split, and comes from this Python call to `load_dataset`:

```python
from datasets import load_dataset
dataset = load_dataset("jamescalam/ai-arxiv2-chunks", split="train[:20000]")
```